After a week of leave, Grace, a product director, needs to know what leadership decided. The details are scattered across a SharePoint document, several Slack conversations, a Gmail thread and a Google Drive file, and she must be able to show her team where each decision came from.

Claude enterprise search, the "Ask Your Org" project on Team and Enterprise plans, does this gathering for her. Grace opens the project and asks, "What were the key decisions from last week's leadership meetings?" Claude searches across all of her connected data sources and synthesizes what it finds into one unified response with source citations. The search covers the tools she has connected, so she should authenticate with each of those services before asking.